# Design note: IP allowlist rollout for a Claude Enterprise organization

**Goal.** Limit access to the covered Claude apps to our known networks with IP allowlisting, which is in beta.

**Who makes the change.** An owner or primary owner must do it. Admins in a Claude Enterprise organization can't edit the list.

**Where.** The **IP allowlist** toggle is in claude.ai on the **Organization and access** page, under **Organization settings**. (Claude Platform organizations use the Claude Console's Security page instead.) Flipping the toggle has no effect before the owner saves, so the ranges can be entered first.

**Preparation.** Collect the public IPv4 and IPv6 addresses of every network in use, such as offices, VPNs, proxies, data centers and CI systems, along with the owner's current network. Home and mobile addresses often change without notice, so entries for them can go stale.

**Verification.** Expect up to 15 minutes before the change applies. Open connections, the Office add-ins and Remote Tools can lag further in an Enterprise organization, so an early success there does not show that an address is listed. Ask users on each network to confirm that Claude still opens, watch applications for 403 `permission_error` responses, and add whatever was missed.

**User guidance.** Blocked users should connect to the office network or VPN and click **Try again**, or reload if the button is absent. An owner on a listed network can also add their address.